**Once a Managed Agents session reports idle, is it safe to treat the file list as complete? I'm writing an integration test in Java that asserts the agent's report exists.**

Not immediately. Output files from a Managed Agents session can take a few seconds to be listed after the session goes idle, so a test that lists files at the instant it sees the idle event may not find the report yet. Have the test allow for that delay, for example by waiting briefly and listing again before it fails. The session-scoped listing in the Anthropic Java SDK is this beta call:

```java
var page = client.beta().files().list(FileListParams.builder()
    .scopeId(session.id())
    .addBeta("managed-agents-2026-04-01")
    .build());
```

A non-empty result doesn't prove the outputs have arrived, because the list also holds any files you mounted into the session.